A technical writer is composing a long, multi-paragraph request for Claude Code and finds the terminal input line awkward for rearranging sentences. He would rather draft it in the editor he uses all day.

Claude Code 2.0.10 added Ctrl-G for this: pressing it lets him edit the prompt in the system's configured text editor.

That release carried four other changes he may notice. The terminal renderer was rewritten, for what the changelog calls a "buttery smooth UI". Shell commands gained tab completion in bash mode. MCP servers became something he can enable or disable by @mentioning them or in `/mcp`. Finally, PreToolUse hooks gained the ability to modify tool inputs.